**Q: We're on the Claude Team plan. I figured Security Center would be somewhere in our settings too. Am I missing it?**

It isn't part of the Team plan. Security Center is available on Enterprise plans only, where it appears in Organization settings, and it is a beta feature. Its job is to compare your organization's security settings with the configuration that Anthropic recommends. That comparison applies where a recommended configuration exists, so a setting without a recommendation has nothing to be compared against.